**Q: What is OpenRush? I saw the name among the Claude plugins and couldn't tell what it's for.**

OpenRush is a plugin listed in the Claude marketplace for search engine optimization (SEO) and competitor analysis. Its listing describes it as "SEO and competitor analysis with live search data: keyword research, rank tracking, gap analysis, and site audits." Those four areas are its stated scope: researching keywords, tracking where pages rank, analyzing gaps against competitors, and auditing a site. The listing, at claude.com/marketplace/plugins/openrush, has an "Add to Claude" button and names 24 tools, among them `research_keywords` and `audit_site`.